Migration Guide is the Claude Platform page that points onward to other guides. Opening `https://platform.claude.com/docs/en/about-claude/models/migration-guide.md` shows a list of per-model migration guides. A developer who is moving to a new Claude model finds the target model in that list, meaning the model being moved to, and fetches its guide as the next step.